Cyclical businesses are better suited to a terminal value built from final-year EBITDA times a multiple, according to `valuation-methodologies.md`, the valuation reference of Anthropic's initiating-coverage skill. The multiple comes from current trading comparables. The file offers this alongside the perpetuity growth method as the second of two ways to determine terminal value in a DCF model, and calls it the exit multiple method.